**Q: My MCP server prompt says "format this document nicely." I tried it on one file and it looked okay. Is that enough?**

Both the wording and the testing need more work. An MCP server prompt should contain detailed, specific instructions rather than a vague request. A Markdown formatting prompt, for example, can state the goal, give the id of the document, ask for headers, bullet points and tables as necessary, and name the tool to edit with. A single trial is also too little, because prompts should be tested thoroughly with different inputs. The MCP Inspector helps with this: its Prompts section accepts parameter values and shows the messages that would be sent to Claude.